**My hook keeps logging `no_runner_registered`. Where do I look?**

In Claude Code self-hosted environments (public beta, Team and Enterprise plans; orchestrator on v2.1.318 or later), this `CLAUDE_RUNNER_SPAWN_REASON` value means no runner registered for the previous spawn request within `--expected-spawn-seconds`, and Anthropic recorded no failure report for it. Read the session's earlier lines across all orchestrator replicas:

- `stop: no nack for session=` or `nack failed session=` means no failure report was recorded. Read any `spawn-runner` hook error before that line. If the orchestrator was stopping, look at `--shutdown-drain-sec`, which lets running hooks finish.
- After an `ok session=` line, where the hook exited 0, check that its runner started and registered within `--expected-spawn-seconds`.
- If no replica logged the request, check your orchestrators for restarts and `poll failed` lines.